Customers of a real-estate listing analyzer pay in credits, and the developer set each charge by measuring the length of the text shown on screen. Month after month, the credits collected fell short of what Claude cost.

Text on screen is the wrong yardstick when thinking, Claude's reasoning before an answer, is active. The Claude API bills the number in `usage.output_tokens`, and that number covers the full thinking, so it won't line up with what a reader can see. Progress updates also count toward it at their full length.

The fix is to meter credits from `usage.output_tokens`. One caution applies to any breakdown: `usage.output_tokens_details.thinking_tokens` gives the thinking share only and leaves progress updates out. Subtracting it from `output_tokens` leaves a remainder that still contains any progress updates alongside the answer.